The `--marketplace` option on Claude Code's plugin install commands adds a marketplace (a JSON catalog of plugins) and installs a plugin from it in a single step. It works in two places with different version requirements. Inside a session, `/plugin install` accepts it on Claude Code v2.1.275 or later:

```
/plugin install deploy-helper --marketplace your-org/your-marketplace
```

From the shell, `claude plugin install` accepts it on Claude Code v2.1.292 or later:

```bash
claude plugin install deploy-helper --marketplace your-org/your-marketplace
```